A bike-share operator's engineer spent an hour hunting for a mistake in an unchanged plugin repository because the morning check came back invalid with `marketplace_host_timeout`.

That code does not call for an edit yet. In a marketplace validation report from the Claude Enterprise Plugins API, certain codes mark transient conditions, meaning an identical request might succeed later:

- `marketplace_host_rate_limited`
- `marketplace_host_server_error`
- `marketplace_host_timeout`
- `marketplace_host_unreachable`
- `marketplace_repo_access_denied`
- `marketplace_sync_transient_fetch_budget_exhausted`
- `marketplace_validate_network_error`
- `marketplace_validate_deadline_exceeded`, which is usually transient but not always

The morning job can compare report codes against this list and schedule another attempt before alerting anyone. Success on retry is possible, not promised. Attempts should be spaced out, because `validate_repository` and `validate_archive` together allow 10 validations a minute per organization, and each one can run for up to 120 seconds.